Common jobs on a Kubernetes cluster each map to a named tool that Claude can call. Applying a YAML manifest uses `kubectl_apply`, and fetching logs uses `kubectl_logs`. For getting or listing resources there is `kubectl_get`; for describing them, `kubectl_describe`. Creation goes through `kubectl_create` and deletion through `kubectl_delete`. Together they belong to the unified kubectl API for managing resources in the Kubernetes MCP Server, which is listed in the Claude plugin marketplace on claude.com.